A backend developer, Sunil, has been told that his old claude.ai conversations can be moved into the desktop app his company issued, and he has been hunting through the menus for the place to start.

The starting point is the **Import from Claude** wizard in Claude Desktop on third-party (3P). In Claude Desktop, he goes to **Settings > Import & export** and clicks **Import…**, which opens the wizard. Two conditions apply. Claude Desktop has to be installed and running in third-party mode, where it works with the organization's own inference provider. His administrator also has to have turned import on by setting `claudeAiImport` with `enabled` set to `true` in the managed configuration, because the wizard is off by default. If Sunil finds no **Import & export** page, or a page without the **Import…** button that reports import is turned off, his administrator has not yet enabled it.